**`match`, `methods`, `read_only` and `bundle_id` across Claude Tag SDKs**

`match`, `methods`, `read_only` and `bundle_id` are fields of a domain entry (a Bundle's allow or block entry) in the Claude Tag API, a beta for Claude Enterprise organizations only. Some SDK languages spell them differently:

- `match`: `request_match` in Rust, `Match` in C# and Go
- `methods`: `http_methods` in Ruby
- `read_only`: `readOnly` in Java and PHP
- `bundle_id`: `bundleId` in Java, `bundleID` in PHP, `BundleID` in C# and Go